`fallback_credit_token` has two settings that it can't be combined with on the Claude Messages API. The parameter belongs to the fallback credit beta and carries a refusal's token to a retry on another model, which lowers that retry's cost. The first conflict is `fallbacks`: a retry that sends the token can't set it. The second is `resumption`, which turns on Resumable Messages: a request with it turned on can't send the token. With Resumable Messages, the resumption token gives the same credit.